**The `rate_limits` object in Claude Code status line data**

`rate_limits` is an object in the JSON session data that Claude Code sends on stdin to a status line script, the script whose output fills the bar at the bottom of Claude Code. It lets the script display claude.ai subscription rate limit usage, or spend against a Claude apps gateway spend limit. It exists only for claude.ai Pro, Max, and Ultra subscribers or behind a gateway with spend limits, and only after the first API response. In Python:

```python
data = json.load(sys.stdin)
rate = data.get('rate_limits', {})
```